A user whose legal-builder-hub settings still live at the old cache location, `~/.claude/plugins/cache/claude-for-legal/legal-builder-hub/*/CLAUDE.md`, has a migration path. Two conditions apply: the cached file must be populated, with no `[PLACEHOLDER]` markers left in it, and there must be no file yet at `~/.claude/plugins/config/claude-for-legal/legal-builder-hub/CLAUDE.md`. When both hold, Claude is instructed to copy the cached file over and report to the user what moved. The instruction is part of the first step of `/cold-start-interview` in anthropics/claude-for-legal.